**Do calls on your own bill need to switch to the customer's profile?**

They don't. Once a customer links through Linked billing (beta, Claude Platform), calls that the customer funds must name the customer's profile, but Claude API calls that you fund may keep naming the individual who made them. You pay by leaving out `billing_policy` or by setting `bill_to` to `"self"`, which requires the beta header. Organizations that Anthropic has limited to billing customers get `linked_billing_required` instead. With the Python SDK's `client.beta.messages.create`, the person's ID goes in `user_profile_id`:

```python
betas=["user-profiles-billing-2026-10-01"],
user_profile_id="uprof_01HV9Z",  # individual's profile
billing_policy={"type": "billing_policy", "bill_to": "self"},
```